Pasting a new HashiCorp Vault token by hand whenever the old one lapses would be a chore for the lone sysadmin of a fishing-gear retailer. She plans to run Vault Agent beside the self-hosted Claude Managed Agents server that powers the product-advice agent, and let it refresh a token on disk.

That arrangement matches the `token_file` login method. With `secret_store.type: hashicorp_vault`, set `secret_store.token_file` (`CMA_SECRET_STORE__TOKEN_FILE`) to the path of a file containing a Vault token that another process keeps current.

```yaml
secret_store:
  type: hashicorp_vault
  prefix: advice/
  address: https://vault.example.com
  token_file: /var/run/vault-agent/token
```

The server offers three login methods, `token_file`, `kubernetes`, and `approle`, and exactly one must be set. Having chosen the file, she adds no `kubernetes` or `approle` settings.